**Q: For CVP Specialized Access, is it enough to put security keys on the workspace logins, and is there a grace period?**

Workspace logins are only one of five areas, and the rule applies from the time you get access. Under Specialized Access in Anthropic's Cyber Verification Program (CVP), phishing-resistant multi-factor authentication must protect:

1. all accounts that can sign in to the Granted Workspace (the workspace your grant covers) or hold credentials for it
2. Approved Users' accounts at your identity provider
3. AWS, Google Cloud, or Azure identities that can call the model
4. administrative access to anything that issues or stores model credentials
5. any virtual desktop or enclave used to meet the requirements

The December 15, 2026 cutoff date for this kind of authentication belongs to Defense Access, not Specialized Access.